**Q: I passed a network share to Claude Code with `--add-dir` at launch. The session started with no error, but the directory isn't there. Did it fail silently?**

Claude Code refused the path and started without that directory. This happens whenever a network path arrives at startup, through `--add-dir` or through `permissions.additionalDirectories`. In an interactive session the message isn't displayed at startup, because it's written to the debug log along with the other startup warnings.

You do see the message if you run `/add-dir` with a network path. It opens like this:

```text
\\server\share is a network path, which cannot be added as a working directory.
```